"Hybrid Approach: Structure + Visual" is one of the methods in FORMS.md, the form-filling guide of the pdf skill in Anthropic's anthropics/skills GitHub repository. It applies to PDFs that have no fillable form fields. The guide prescribes it when structure extraction, which records detected form elements in form_structure.json, works for most fields but misses some elements. Circular checkboxes and unusual form controls are the examples it gives. As the name suggests, the method combines extracted structure for the detected fields with visual analysis of page images for the missing ones.